Content leaving the protection of a customer's own key is a visible action. If an organization uses customer-managed encryption keys (CMEK) and Anthropic performs a safety preservation outside that key, Access Transparency reports it as an event of its own, separate from any record of a human view. No second integration is needed to read it, because it arrives on the same Compliance API Activity Feed as `anthropic_access` events. The type to look for is:

```json
"type": "cmek_preserve"
```